**What `409` usually means for Claude Tag settings**

`409` is the conflict error that the Claude Tag API can return when another change is made while a settings request is running. It usually means that the API stored no setting from the request. "Usually" is the exact claim, so a `409` isn't a guarantee that nothing was written. The API is in beta, and access is limited to Claude Enterprise organizations.